The Cyber Verification Program (CVP) ties its available tiers to how a customer accesses Claude. Pro, Max, and Ultra plans get Defense Access only and are for individuals. Team plans also get Defense Access only, and the access applies to every user. Enterprise plans and Claude Console (API) can get all three tiers: Defense Access, Red Team Access, and Specialized Access. An admin assigns access by role on Enterprise and by workspace in Claude Console.